**Finding a lawyer before a contract is signed**

A non-lawyer who needs legal review before signing can ask a professional regulator for a referral. That means the state bar in the US, the SRA or Bar Standards Board in England & Wales, the Law Society in Scotland, NI, Ireland, Canada or Australia, or the equivalent elsewhere. They also receive a one-page brief listing the counterparty, the contract value, each issue and its resolution, any risk the lawyer accepted, and questions to raise before the envelope is sent. Both come from the pre-signature gate in Anthropic's claude-for-legal `vendor-agreement-review` skill.